**"Automatically approve" mode in Claude in Chrome**

"Automatically approve" is the default mode of the Cowork side panel in Claude in Chrome, the version of the panel that runs as a Claude Cowork session. In this mode Claude works continuously and pauses only when an action needs the user's approval. The Cowork side panel is used on Pro, Max, Ultra, and Team plans, and on Enterprise plans where an admin has enabled it.